A rejected API key (401), a rate limit (429) or a timeout does not mean a resource is absent, so such failures keep their own errors in the user-profile resource example from the mcp-builder skill's SDK v2 guide in anthropics/skills. That Model Context Protocol (MCP) handler first rejects a badly formed `userId` with `new ProtocolError(ProtocolErrorCode.InvalidParams, ...)`. Only when the upstream API answers 404, detected through the example's status-carrying `ApiError` class, does it throw `new ResourceNotFoundError(uri.href)`.

```typescript
const user = await apiRequest<unknown>(`users/${userId}`, {}, ctx.mcpReq.signal).catch((error: unknown) => {
  // Only a 404 means the resource is missing; a 401, 429, or timeout keeps its own error
  if (error instanceof ApiError && error.status === 404) throw new ResourceNotFoundError(uri.href);
  throw error;
});
```